**Q: First time publishing an Agent Skill for my coworkers! How much testing counts as enough?**

The pre-sharing checklist has four testing items. Create at least three evaluations for the Skill; three is the minimum. Test it with Haiku, Sonnet and Opus, so that all three are covered and not only the one you normally use. Test it with real usage scenarios, meaning the kinds of requests your coworkers will actually make. Real requests also let you verify that Claude can navigate the Skill's directory structure. Finally, incorporate team feedback if applicable. Since yours is meant for coworkers, ask some of them for comments and fold those in before you share it.